**Why does my Claude agent's cost explode as tasks get longer, and what should I fix first?**

By default, each turn of an agentic task sends the complete conversation again: the system prompt, the tool definitions and all earlier turns. In a 40-turn task, the opening turn goes out 40 times. As a result, task cost rises with roughly the square of the number of turns, so a task twice as long costs around four times as much.

Enable prompt caching before you touch any other lever. It bills the repeated prefix at a reduced cache-read rate, leaves output quality intact, and applies to any workload on any model. In Anthropic's measurements it was usually the lever with the largest effect.